The Schwab read rules in Anthropic's Claude for Financial Advisors plugin tell Claude to carry values in the form Schwab gives them and to say what that form means. Amounts come back as numbers. The day change comes back as text, such as `+$8.84(0.77%)`. An amount in parentheses with no sign is a loss or a negative amount, and Claude marks it as a loss. A holding period is either a number of days, which means the lot is short-term, or a label meaning long-term.